A window that refuses to move and a cell that is hard to select each have a fix in desktop automation with Claude. For the first, pressing a key like Page Down may succeed where scrolling up, down, left or right by a set amount did nothing. For the second, finer mouse control plus modifier-key combinations can isolate single cells, though complicated spreadsheet work might still take several tries. In the computer use tool, that finer control comes from `left_mouse_down` and `left_mouse_up`.